Text written for a Shopify product page does not suit a social feed, so reusing a product description as it stands is the wrong move when drafting a post. The better method is to find the single concrete point in the description, build the post's benefit line from that, and discard everything else. Claude receives this direction from the social-content-engine skill, which belongs to Anthropic's small-business plugin.